Seventeen listed tools let Claude create things in an account on the Faraday customer context platform. Data ingestion resources appear in `create_connection`, `create_dataset`, `create_trait` and `create_stream`. Populations and behavior models appear in `create_cohort`, `create_outcome`, `create_persona_set` and `create_recommender`, and delivery resources in `create_scope` and `create_target`. The rest are `create_account`, `create_attribute`, `create_market_opportunity_analysis`, `create_place`, `create_upload`, `create_use_case` and `create_webhook_endpoint`. All are write tools of the Faraday connector in the Claude marketplace.